Amazon Bedrock is the one place where the older computer use tool `computer_20251124` is not rejected by Claude Fable 5.2 and Claude Mythos 5.2. For `computer_20250124` there is no such place, as both models refuse it everywhere. The form that works for them anywhere computer use is available, Claude Platform on AWS for Claude Fable 5.2 among those platforms, is the computer toolset, declared as `{"type": "computer_toolset_20260801"}`.